**Q: Our receiver was down for an hour. I figured Anthropic queues failed Managed Agents webhooks and flushes them once we're back. Is there at least a list of what we missed?**

Neither happens. Each event gets up to three delivery attempts per endpoint, and once the final one fails the event is dropped. It isn't held in a queue, and nothing tells you that it was lost.

Managed Agents webhooks are not a durable log. When your application has to observe every state transition, add reconciliation: list or fetch the resources you care about, such as sessions or vaults, and compare them with your own records. After this outage, that same pass is how you bring your records up to date.